A QA engineer updates Claude Code and presses the shortcut she had used to cycle through views. It now flips between only two of them, and the focused one seems to be missing.

The view still exists, but Claude Code 2.1.110 gave it a separate control. That release changed `Ctrl+O` so that it toggles between the normal transcript and the verbose transcript only. Focus view was taken off the shortcut and is toggled with a new command:

```
/focus
```

From 2.1.110 she has two controls for two jobs. `Ctrl+O` switches the transcript between normal and verbose detail, and `/focus` turns focus view on or off separately.